Before her platform team commits engineering time, Hannah wants to know whether the interface for listing MCP (Model Context Protocol) servers has a settled version they can build a private catalog against, or whether it is still taking shape.

The relevant piece is the Registry API specification, an OpenAPI spec that defines how any registry, official or private, exposes server metadata. The MCP Registry Working Group owns it, and its charter sets a success criterion that the Registry API v1 specification be finalized and stable. The charter treats this as an aim still ahead: the "Registry API v1 GA" work item is marked Ideating, with both target date and champion TBD. Hannah should also note that the official registry's codebase supports that one instance only and is not intended for external deployments, so the group makes no commitment to a reusable registry implementation.